Darnell, a DevOps contractor, has three AWS values in his shell: an access key ID, a secret key and a session token. He is building a curl command to turn span delivery back on for a client who uses Claude Platform on AWS. The first two values fit into `--user`, and he can't see where the third belongs.

It goes in a header. For the Update a Telemetry Destination endpoint, which changes a telemetry destination (an OTLP/HTTP endpoint that receives OpenTelemetry spans), the Claude Platform on AWS example passes the session token as `x-amz-security-token`, next to the SigV4 signing options:

```bash
--aws-sigv4 "aws:amz:$AWS_REGION:aws-external-anthropic" \
--user "$AWS_ACCESS_KEY_ID:$AWS_SECRET_ACCESS_KEY" \
-H "x-amz-security-token: $AWS_SESSION_TOKEN" \
```

Darnell then adds the body `{"state": {"type": "enabled"}}` to start deliveries again. Enabling the destination doesn't reset its `delivery_health`.